# Troubleshooting: `count_tokens` on the Claude API did not return 200

**Symptom.** A call to `POST /v1/messages/count_tokens`, the Claude API endpoint that counts a Message's tokens without creating it, came back with an error status.

**First check.** Open the response body and read `error.details.error_code`. The endpoint puts its specific error codes in that field. Any method of the Claude API can also return the general HTTP errors, so this endpoint's own codes are not the only failures to expect.

**The code starts with `request_`.** Four codes concern the request body, and they are split over two statuses:

| Code | HTTP status |
|---|---|
| `request_body_encoding_invalid` | 400 |
| `request_body_encoding_unsupported` | 400 |
| `request_json_values_limit_exceeded` | 400 |
| `request_body_too_large_after_decoding` | 413 |

**The code starts with `compaction_`.** Six of the seven compaction codes arrive as 400 errors: `compaction_block_ambiguous`, `compaction_block_misplaced`, `compaction_content_mismatch`, `compaction_nothing_to_summarize`, `compaction_signature_invalid` and `compaction_tool_changes_mismatch`. The seventh, `compaction_unavailable`, is the exception and arrives with status 529.

**The status is 429.** Look for `enforced_spend_limit_reached` in `error.details.error_code`. Among the codes specific to `count_tokens`, it is the one paired with 429.

**Logging advice.** A log line that records only the status hides the detail, because many different codes share 400. Record the status and the value of `error.details.error_code` together, so that `request_body_encoding_invalid` and `compaction_signature_invalid` can be told apart later even though both are 400 responses.